**Our admin narrowed the workspace's allowed geos yesterday, and now a running Managed Agents session won't take new turns. The agent's pin was valid when I set it, so shouldn't it be grandfathered in?**

There is no grandfathering. In Claude Managed Agents (beta), an agent's `inference_geo` pin, set in its `model` object, has to be permitted by the workspace's `allowed_inference_geos` list as that list currently stands. Once the list changes and excludes the pinned geo, two things follow: the agent can't be used to start new sessions, and sessions already running refuse further turns.

Having been allowed at the time you set it gives the pin no exemption. The behavior is strict because workspaces depend on these checks for compliance and data residency.